**Q: Doing capacity math for our fallback model's requests-per-minute limit. One server-side fallback attempt equals one request, right? We send fast mode traffic through the Claude API.**

A: That holds less often than your math assumes, because one case counts double. In server-side fallback, an attempt that is refused at fast speed and then runs at standard speed counts as two requests against that model's requests-per-minute limit.

As an example, if 30 fallback attempts in one minute are refused at fast speed and run at standard speed, they use 60 requests of that model's limit. Allow for that on any fallback model where attempts can start fast and finish standard. An entry with `speed: "standard"` runs at standard speed from the outset, and setting it requires naming your fallback models rather than using `fallbacks: "default"`.